**Claude Cowork versus a claude.ai chat for image audits**

Claude Cowork gives Claude Opus 5.5 an entire folder, assets and reference documents together, plus the working context to process something like 200 files in one task and the ability to schedule the audit. High-resolution image reading is a property of the model, not of Claude Cowork. A claude.ai chat with Opus 5.5 selected offers the same reading quality on a handful of uploads, so Claude Cowork is the choice when the job is at folder scale.